A Message Batch in the Claude API starts processing immediately after it is created with `POST /v1/messages/batches`. An immediate start does not mean an immediate finish, since a batch can take up to 24 hours to complete. Code that calls the beta Create a Message Batch endpoint should therefore allow for results that are not ready until as much as a day later.